Reviewing a colleague's container config for a crossword-generation agent, a developer spots a host volume mapped over the notes folder, with the comment "so clue history survives when the container dies."

That mapping can be deleted. The team uses memory stores with Claude Managed Agents (beta on the Claude API) in the self-hosted sandbox-per-session pattern, where each session gets its own sandbox. The lasting copy of every memory lives in the store. The team's worker process downloads the store into the sandbox and syncs the agent's changes back, so the directories inside the container are working copies that need no bind mount to the host.

One thing does have to be true of the sandbox image: `/mnt/memory` must be writable. The image should leave out any directory for an individual store, because the worker creates those and fails the work item if something already exists at a store's path.